**Charts with missing axes or a legend over the plot**

Excel may show a new openpyxl chart with its title or legend covering the plot, with a rounded frame, or with no axes at all. Anthropic's xlsx skill pairs these problems with settings that Claude applies to every new chart. Overlap is prevented by `.overlay = False` on `chart.legend` and on each title given, such as `chart.title` or `chart.x_axis.title`. Axes are kept, on charts that have them (not pie or doughnut), by `chart.x_axis.delete = False` and `chart.y_axis.delete = False`. The frame is handled by `chart.roundedCorners = False`.